Everything in a museum audio-guide backend worked until the team gave its agent stored memory. Creating agents and starting runs still succeed, but each request to the new memory endpoints comes back with a 400. The backend has a middleware layer that adds one opt-in header to all traffic sent through the Anthropic SDK.

That middleware is the cause. It adds `managed-agents-2026-04-01`, the beta header for Claude Managed Agents. On `client.beta.memory_stores.*` calls the SDK already sets `agent-memory-2026-07-22`, the beta header for Memory Stores, so each request goes out with both. Sending both on a memory store request returns a 400.

The fix is to stop adding `managed-agents-2026-04-01` to memory store calls. The SDK sets it on agent, environment, session, vault, deployment and deployment run calls anyway. Only session-scoped file listing, `files.list` filtered by `scope_id`, needs it passed by hand.